Three Anthropic SDKs, those for Python, TypeScript, and Go, trace Managed Agents tool execution with OpenTelemetry, and they do so in two places. One is the session tool runner, where each tool that it runs is traced. The other is the environment worker in a self-hosted sandbox, a setup where your sandbox runs the tools. The worker emits a span for each tool that it runs and groups those spans under one `anthropic.environment.work` span per work item.